A consultant named Tomasz is registering a new application in Microsoft Entra for a client, an architecture studio that uses Claude for M365 on the Bedrock direct path and wants to restrict who can assume its Amazon Bedrock role. The studio works in Excel, PowerPoint, and Word, often in the browser, and has no plans for Outlook. Tomasz wonders which permissions he can skip.

He can leave out the mail and calendar permissions, because those are for Claude for Outlook only. He cannot skip `User.Read`: every Office app needs it, granted with admin consent. Because the architects open Excel, PowerPoint, and Word on the web, he also adds a single-page application redirect URI to the registration:

```text
https://pivot.claude.ai/msal-redirect.html
```

If the studio adopts Outlook later, the mail and calendar permissions apply at that point.